Grant writers at a community arts nonprofit complain that long proposal drafts end halfway through the budget narrative. Their workaround is regenerating from scratch, which produces a different draft each time.

When a Claude Messages API response has `stop_reason` equal to `max_tokens`, it reached the request's output limit, and the text so far can be extended. Save that text, then send a new request with three messages: the original prompt, the accumulated text as an assistant turn, and a short user instruction to go on. In Python:

```python
messages = [
    {"role": "user", "content": prompt},
    {"role": "assistant", "content": full_response},
    {"role": "user", "content": "Please continue from where you left off."},
]
response = client.messages.create(
    model="claude-opus-5-6", messages=messages, max_tokens=4096
)
```

The new text is appended to `full_response`. If the request enables Resumable Messages (beta), this pattern can lose text, and the turn should be resumed through that feature's own steps.